# Help desk runbook: "I can't get to artifacts in Claude"

Work through these checks when a member of a Claude Team or Enterprise organization reports a missing artifact or feature.

1. **Where are they working?** Artifacts run in Claude on web and desktop, in Claude Code, and at claude.ai/design for standalone Claude Design until it closes. Claude for iOS and Android supports asking for an artifact, viewing it, and editing docs, decks, designs, and sheets. Artifacts aren't offered through third-party cloud platforms.
2. **Is it Claude Code with zero data retention (ZDR)?** With ZDR for Claude Code, artifacts aren't available there. Chat and Cowork have them, outside ZDR coverage. Customer-managed encryption keys (CMEK) are not a blocker, since artifacts are available with CMEK.
3. **Is the feature on for the organization?** On Enterprise plans, a custom role controls per-user access only once the organization setting is on. No role overrides a feature that is off.
4. **Is the organization HIPAA-ready?** An Owner can enable Docs, Slides, Design, Data, and Motion (beta) in Organization settings > Artifacts after accepting the terms. The Business Associate Agreement doesn't cover them, so protected health information must stay out.
5. **Did group membership change?** Someone dropped from a group, including through the identity provider, loses that group's access shortly after the sync. A direct share or another group preserves it.
6. **Is the person still in the organization?** Removal, including through the identity provider, ends their artifact access at the same time.